**Q: So I usually have a ridiculous number of tabs open, and I gave Claude in Chrome one giant multi-part job. Everything feels sluggish now. Any way to speed it up?**

Both habits you describe match the two fixes for Claude in Chrome performance issues. First, close the tabs you don't need, which frees up browser resources. Second, consider splitting a complex task into smaller steps. For example, instead of asking Claude to gather details from several pages, compare them, and write up the result in a single request, ask for the gathering first and the comparison and write-up afterward.